**Limiting which groups can use a Claude connector**

An admin who wants only certain groups to reach a tool like Salesforce through Claude will not find that control among the skill and plugin policy settings. User-created skills, Skill sharing and Publishing, which make up the governance posture, do not at present affect connectors. The control for a connector is an org-wide on/off switch. Per-group scoping of connectors exists on Enterprise plans, where it is done with custom roles.